For a Claude Code productivity report, Claude is given session counts, spending, pull requests, token figures and tool statistics. Sessions, cost, pull requests, duration and leading users go in `claude_code_sessions`, `total_cost`, `pull_requests`, `avg_session_duration`, `top_users` and `cost_per_pr`. Input and output tokens with their costs go in `token_usage`. Counts for Edit, MultiEdit, Write, Read and Bash go in `tool_usage`, and `tool_acceptance_rates` covers Edit, MultiEdit and Write. This is the sample metrics JSON of the ROI report generation prompt in anthropics/claude-code-monitoring-guide, whose numbers are examples to be replaced with real telemetry data.